**Fields of a `schema_enforcement_failed` response**

`stop_reason: "schema_enforcement_failed"` arrives from the Claude API with status code 200, on models later than Claude 5.5, when structured output misses its schema. The accompanying `stop_details` field is `null`, which appears as `None` in Python, `nil` in Ruby and `Optional.empty()` in Java. Streaming clients find the stop reason in the `message_delta` event. It isn't treated as an error, except where a platform or feature, such as Amazon Bedrock or message threads, changes what you receive.